**`client.beta.vaults.mcp_oauth_validate` isn't found in Python. Wrong name, or wrong place?**

The name is right and the place is wrong. In Claude Managed Agents (beta), `mcp_oauth_validate` is a method of credentials, which are nested one level under vaults. The full paths are:

- Python and TypeScript: `client.beta.vaults.credentials.mcp_oauth_validate`
- Go: `client.Beta.Vaults.Credentials.McpOauthValidate`

The vault resource has only `create`, `retrieve`, `update`, `list`, `delete` and `archive`. Credentials have those same six methods, and `mcp_oauth_validate` is the one extra, which makes it easy to assume that the two resources match. In Go, copy the capitalization exactly: it is `McpOauthValidate`, with only the first letter of each word in upper case.